Before a workshop, an instructor named Hanna drafts a step in which attendees attach an outside server to their accounts from the terminal. Her attendees have different subscriptions, so she needs to know who can follow along.

The step uses `claude mcp add --web` in Claude Code. Given a name and an https:// address, it adds a remote MCP server to a claude.ai account as a connector. The claude.com changelog entry of Dec 3, 2026 says the `--web` option is available to people signed in with claude.ai on Pro, Max, Ultra, Team, and Enterprise plans, in eligible setups.

Hanna's handout therefore lists three conditions: being signed in with claude.ai, being on one of those five plans, and having an eligible setup. She also notes that attendees on Team and Enterprise plans connect servers that their organization has added.